Three kinds of departure fall under one label in the preliminary trial protocols drafted with Anthropic's clinical-trial-protocol skill for Claude Code: straying from the procedures the protocol lays out, from the criteria that decide who is included in or excluded from the study, or from good clinical practice. Any one of them is enough for the skill to call the event a protocol deviation.